The mockup for a veterinary clinic chain's manager app shows a "60% done" bar, a quiz grade and hours studied beside each receptionist's Claude course. A developer checks whether those widgets can be filled with real numbers.

They can't be filled from Claude Academy enrollments. The Admin API returns these records at `GET /v1/organizations/academy/enrollments`, and they leave out scores, quiz attempts, time spent, and progress through a course's lessons.

What an enrollment does hold is coarser. `status.type` says whether the member is `enrolled`, `in_progress`, `completed` or `withdrawn`. `created_at` gives the first enrollment time, `status.completed_at` appears on completed courses, and `badge_issued_at` shows when the badge was earned, or `null`. A status label with those dates can replace the three widgets. Estimating study time from `updated_at` doesn't work either, since lessons don't change it unless the status changes.